**Since all threads in a Claude Managed Agents session live in one container, my verifier should already know which files the extractor produced, shouldn't it?**

It can open them, but it won't know where they are unless its task says so. In a Managed Agents (beta) multiagent session, each agent runs in a thread, a context-isolated event stream with its own conversation history. Threads share the container's filesystem and do not share each other's conversation. A path mentioned in the extractor's thread, or in the lead's, is not visible to the verifier.

Every delegated task must therefore include its input and output file paths. For the extractor, that means the documents to read and where to write the JSON; for the verifier, the JSON file and the document to check it against. Put this rule in the lead's `system` prompt, along with passing on constraints and the report format.